Rafael, a freelance web developer, ran a vulnerability scan on a client's shop three weeks ago. Since then he has rewritten the checkout code. Now he wants ready-made fixes for what the scan found.

The "Suggest patches" job in the Claude Security plugin for Claude Code turns a report's findings into patch files that he applies when he chooses. He reaches it from the `/claude-security` menu, and it works either from an existing report he picks or from a fresh scan that it runs first.

His rewrite matters, because the report has to still describe the current code. The plugin will not draft a fix against code the scan never saw, and when a report has gone stale it says so rather than patching from it. If Rafael's old report no longer matches, the fresh-scan route gets him patches for today's code.